# Handling unfinished web search turns with the Claude Python SDK

Not every Messages API response that involves the web search tool ends with `stop_reason: "end_turn"`. These steps cover the two stop reasons that leave a search turn unfinished.

**Step 1: continue after `pause_turn`.** The API can pause a search turn that runs long. Put the paused assistant message into a new request without editing it:

```python
client = anthropic.Anthropic()

tools = [{"type": "web_search_20250305", "name": "web_search", "max_uses": 10}]
messages = [{"role": "user", "content": "Compare three open-source vector databases."}]

response = client.messages.create(
    model="claude-opus-5-6", max_tokens=4096, messages=messages, tools=tools
)

if response.stop_reason == "pause_turn":
    messages.append({"role": "assistant", "content": response.content})
    response = client.messages.create(
        model="claude-opus-5-6", max_tokens=4096, messages=messages, tools=tools
    )
```

**Step 2: add a branch for `tool_use` if the request also defines client tools.** Client tools are the ones that your own code runs. If Claude calls one of them together with web search in a single group of parallel tool calls, the stop reason is `tool_use` and not `pause_turn`. The search has not happened at that point. Send back the client tool results, and the API performs the search while handling that next request.

**Step 3: check whether the request enables Resumable Messages.** The code above does not use this beta feature. A request that does enable it continues a `pause_turn` response with the response's resumption token. Leaving the token out of a continuation request that enables Resumable Messages can produce a 400 error. Resuming with a token also changes the search limit: `max_uses` then applies to each request rather than to the whole turn.